**Importing a claude.ai project that has a main chat and threads**

A claude.ai project with a main chat and threads imports into Claude Desktop on third-party (3P) as an ordinary project in version 20.24353.0 or later. The main chat and each thread become chats. Earlier versions don't import such a project. An export can also leave these projects out, for example the ones that are shared with other people. Check that each project arrived, and save what you need from claude.ai yourself.